**Q: I thought whatever our bootstrap server sends to Claude Desktop just applies. Why are people being asked to approve the gateway address?**

For the gateway address, that changed in Claude Desktop v1.28929.0 (2026-08-11). That release put an `inferenceGatewayBaseUrl` delivered by a bootstrap server (the server that supplies remote configuration) behind the `trustBootstrapDelivery` consent prompt. Each user is asked once to allow the address before it takes effect, and is asked again if the address changes.

There are two exceptions. No prompt appears when the bootstrap URL came from device management, or when `trustBootstrapDelivery` is `true`. If your users are seeing the question, neither condition holds on their machines.